A front-end developer named Marco has been asked to make a landing page match a slide deck, and the only note he received says the deck uses Sunset Boulevard. He needs exact color values, since guessing at "some kind of orange" will not produce a match. Sunset Boulevard is a theme in theme-factory, a skill in Anthropic's anthropics/skills GitHub repository, and its palette has four colors, each given as a hex code (a six-character color value after a `#`):

- Burnt Orange: `#e76f51`
- Coral: `#f4a261`
- Warm Sand: `#e9c46a`
- Deep Purple: `#264653`

Those four entries make up the whole palette listed in `skills/theme-factory/themes/sunset-boulevard.md`. Marco can copy the codes directly into his stylesheet, and the page will then use the same colors that the theme defines.